Conversion-tracking audits, funnel diagnosis and competitor ad research are matched by the tool names `audit_conversion_tracking`, `diagnose_funnel` and `competitor_ads_research`. The same tool list holds `get_campaign_performance`, `get_meta_campaign_performance`, `get_connections_status`, `get_usage_status` and `get_tool_schema`. All eight appear beside per-platform tools like `meta_ads_analytics` in the Claude marketplace listing for Adspirer Marketing Analytics & Attribution, a read-only marketing analytics agent.